**Seeing which plugins a Python agent session loaded**

To find out whether a Claude Code plugin, its skills and its commands made it into a session, Python code inspects the initialization message. The values are read through `message.data.get(...)`. In the Python Claude Agent SDK, that message is an instance of `SystemMessage` with the subtype `"init"`.

```python
import asyncio
from claude_agent_sdk import query, ClaudeAgentOptions, SystemMessage


async def main():
    async for message in query(
        prompt="Hello",
        options=ClaudeAgentOptions(
            plugins=[{"type": "local", "path": "./my-plugin"}]
        ),
    ):
        if isinstance(message, SystemMessage) and message.subtype == "init":
            print("Plugins:", message.data.get("plugins"))
            print("Skills:", message.data.get("skills"))
            print("Commands:", message.data.get("slash_commands"))


asyncio.run(main())
```